Applications that implement the Claude API's bash tool must shorten large command outputs themselves before returning them to Claude. The API performs no truncation of tool results, and it rejects a request that is oversized. A Python helper can cap the number of lines and tell Claude that text was cut:

```python
def truncate_output(output, max_lines=100):
    lines = output.split("\n")
    if len(lines) > max_lines:
        truncated = "\n".join(lines[:max_lines])
        return f"{truncated}\n\n... Output truncated ({len(lines)} total lines) ..."
    return output
```